Streaming from the Claude API once delivered cumulative text, where each update repeated everything so far: `" Hello"`, then `" Hello my"`, then `" Hello my name"`. The newer server-sent events (SSE) format sends just the added text, as in `" Hello"`, `" my"`, `" name"`. The API version that brought this switch to incremental completions is `2023-06-01`.